The CAIS cited-pages rules in Anthropic's Claude for Financial Advisors plugin (`providers/cais/cited-pages.md`) allow one place to get the citation ID and the session ID for a page that CAISey cited: the document itself. The citation ID is in the citation, and the session ID ends the session link. Claude is told never to look for either elsewhere, and specifically never to list, read back or continue the advisor's CAISey threads in order to find one.